A research lab's administrator, Aiko, wanted everyone on the large context window for long manuscripts, yet some researchers kept choosing the standard option in the model list of their third-party Claude Desktop deployment.

Claude Desktop v2.31226.0 (2026-10-08) changed the two settings for this preference in third-party deployments: `inferenceModels[].prefer1m` and `modelPrefer1mContext`. Before, the preference only moved the starting selection, and only for the first model.

From that release, each model that offered a 1M context window and had the preference showed as one model picker entry, with no standard entry beside it. New sessions on that model used the 1M context window, also for people who had picked the standard entry. Sessions already started kept the context window they had, so a researcher in the middle of one gets 1M by starting a new session on a model with the preference.